**Partial periods in report-builder**

The report-builder skill's output template, in Anthropic's small-business plugin, warns that a month-to-date figure compared against a full prior month always looks like a collapse. It tells Claude either to compare like-for-like or to label the figure, and gives this example:

```
**Sales** — USD 21,400 month-to-date through Jul 27 (prior month same-day: USD 19,800, up 8%)
```

A partial period is never to be shown against a full one without saying so. According to the template, that single mistake has sent owners into a panic over a number that was fine.